A data engineer who writes Python all day names everything with lowercase words joined by underscores. He is now preparing variables for a Tres Finance request that starts on-chain data collection, and he wonders whether his usual naming habit will work. It will not: the TRES GraphQL API rejects snake_case variable keys. The `tres-data-collection-commit` skill in the TRES Finance plugin for Claude Code states that all variable keys must be camelCase, where words are joined without underscores and each word after the first is capitalized.

For the `triggerCommit` mutation, which launches a data collection run called a commit, the keys are written `balancesOnly` and `internalAccountIds`:

```graphql
triggerCommit(
  balancesOnly: $balancesOnly
  internalAccountIds: $internalAccountIds
)
```

The rule covers every variable key sent to the API, not only these two.